**Requirements for promptable and non-promptable offerings (EFS)**

The requirements for serving your own customers (end customers) with Enterprise Frontier Safeguards (EFS) differ by offering classification. A promptable offering has open-ended instructions and output, and each of its end customers must be eligible for EFS when first served with it. A non-promptable offering reliably limits instructions, output or both. With EFS on Claude Platform, it can serve all its end customers, and eligibility is needed only for those who store their own safety data and review their own Safety Cases. On a cloud platform, including Claude Platform on AWS, start from the requirements for each kind of offering.